# Comparing the Two Input-Token Limit Types for Claude API Workspaces

In the Claude API, the kind of rate limiter behind a workspace limit is named by `WorkspaceRateLimitType`. Among its values are `fast_itpmca` and `fast_otpm`, along with two similarly named types that concern input tokens: `input_tokens_per_minute` and `input_tokens_per_minute_cache_aware`. What separates these two is their treatment of cache reads, meaning input that a request reads from the cache.

| Question | `input_tokens_per_minute` | `input_tokens_per_minute_cache_aware` |
|---|---|---|
| Are cache reads counted? | Yes, every input token counts | No |
| Is it the usual type of the organization's input-token limit on current models? | No | Yes |
| Does a workspace limit of this type replace the organization's limit? | No, it applies alongside | No, it applies alongside |

## Where they differ

An `input_tokens_per_minute` limit makes no exception for cached input, so a token read from the cache counts like any other input token. The cache-aware type leaves cache reads out of its count. For current Claude models, the input-token limit at the organization level is usually the cache-aware kind, although "usually" means that this is not guaranteed in every case.

## Where they agree

Neither type displaces the organization's limit. Whichever of the two a workspace uses, the organization's limit remains in force, and the workspace limit operates in addition to it. A workspace limit and an organization limit can therefore apply together while counting input tokens by different rules.